To see how many times a run used each tool, such as Read, Write, Bash, Edit, Glob or Grep, a user of Anthropic's skill-creator plugin can look in the run's outputs folder. Per-tool counts are stored in `tool_calls` and their sum in `total_tool_calls`. The executor agent produces this record, which is saved at `<run-dir>/outputs/metrics.json` and documented as `metrics.json`.